The Ivo plugin is a listing in the Claude marketplace that connects Claude to Ivo. Once the two are connected, a user can explore their contracts from Claude, ask questions about those contracts, and compare terms. The plugin also retrieves extracted data, and it returns that data with supporting quotes, so the answers come with evidence drawn from the contracts themselves.